Calls from Emeka's ferry-timetable chatbot keep going out under an API key from a finished client job, although he ran `ant auth login` this morning. His Python code passes no credentials at all:

```python
import anthropic

client = anthropic.Anthropic()
```

The code is fine, because the Anthropic SDK and the `ant` CLI find credentials without help. Both read the `ANTHROPIC_API_KEY` environment variable automatically. Both also use the credentials from `ant auth login` automatically, with one exception: when `ANTHROPIC_API_KEY` is set. Emeka's shell still has the old key in that variable, which stops his sign-in from being used automatically.

He removes the variable from the shell session and from wherever it gets set at startup, then runs the program again. With the variable gone, the SDK uses the CLI sign-in for its Claude API calls, and the code needs no changes.